# Worked Example: A `launch-radar` Handoff

Suppose a platform team has deployed `launch-radar`, the Claude Managed Agent template in Anthropic's anthropics/claude-for-legal repository that matches the product-legal plugin. The agent watches a product roadmap or launch tracker (Jira, Linear, Asana) for launches that need legal review.

The team directs the session with a steering event of the form `Scan tracker for launches in next <N> weeks`. For a four-week window, that reads:

```
Scan tracker for launches in next 4 weeks
```

The orchestrator delegates to three leaf workers: tracker-reader, risk-classifier and memo-writer. A manifest declares a worker as in the first line below, and the deploy script resolves it to the second:

```
callable_agents: [{manifest: ./subagents/x.yaml}]
callable_agents: [{type: agent, id: <created-id>, version: latest}]
```

This multi-agent delegation is a research preview limited to one level, so none of the three workers can call further subagents.

The orchestrator's role is narrow. It holds no Write and reads no raw documents, since "It routes, it does not handle." Under the cookbooks' security model, analyzer workers take structured JSON from readers, apply rules from the user's configuration, and have MCP read access for verification without Write. Writers alone have `Write`, produce the final output, and never see raw documents. Here memo-writer is the worker with `Write`.

Now imagine that the scan surfaces a launch needing a full review memo from another agent. Named agents in these cookbooks never call each other directly, so `launch-radar` emits a `handoff_request` in its output. The reference router, `scripts/orchestrate.py`, or the team's own event bus, delivers that request to the target session as a new steering event. The reference script hard-allowlists targets and schema-validates payloads.